**Holding tools back without a second compile**

Can tools be kept out of Claude's context until a search finds them, in a request that also relies on a compiled grammar, without the Claude API compiling it again? For Claude 5.5 and earlier models the answer is yes. The grammar there is derived from the whole tool list, so deferral gives no cause for recompiling. The two features in this pairing are `defer_loading`, from tool search, and strict mode.